Users running a Claude Desktop task in Auto mode stopped seeing approval cards for most write tools of built-in MCP servers after the release of 2026-12-17, v19.39161.1. The safety check made those decisions instead. An administrator who wants a given tool to keep asking can set it to `ask` in `toolPolicy`, because such tools were left out of the change. The behavior was reported under the managed setting `managedMcpServers`.